Every morning, the dispatchers at Marek's freight company type the same request to Claude: "show the shipment board." Marek built that board as an MCP App, meaning interactive UI that his MCP server renders inside Claude, and he wants people to reach it without typing a prompt.

Entry points solve this. With an entry point, people open an MCP App from the **Artifacts** page in Claude without asking Claude for it, and they can pin the app to the sidebar.

Marek has three conditions to check first. Entry points aren't available in every organization, so he confirms that his has access. They need a connector that's backed by a remote server. And if he later offers the board as a directory connector, entry points are available only under a Verified listing.